An engineer named Lena shipped a feature last sprint and then learned that she had worked from an old copy of the requirements. The team had revised them after she saved her version, and part of her work had to be redone.

Lena's team writes its specs in Productboard, a product management platform that also holds customer feedback and feature plans. The Productboard connector listing in the Claude marketplace speaks to her problem: "In Claude Code, engineers build from the current spec, so what gets built matches what the team agreed." The connector lets Claude work directly with Productboard data, and by the listing's account that means the spec used in Claude Code is the current one.

Before Lena can work this way, a Productboard workspace admin needs to turn on MCP access. Claude will see only what she can see in Productboard.